`chat_channel:read:member` is a Zoom classic OAuth scope described as "View team chat channels as a member". In the classic scopes reference that comes with the Zoom plugin in Anthropic's knowledge-work-plugins GitHub repository, exactly one API is associated with it, and that API is List the members of a mention group. No other channel API is listed under this scope.